The `sim_finalize` prompt of the Clinical Trial Forecast skill (anthropics/life-sciences) asks Claude for eight matplotlib PNG figures at 150 dpi in `figures/`: `effect_waterfall.png`, `anchor_convergence.png`, `pos_sensitivity_curve.png`, `winners_curse.png`, `tornado.png`, `pts_vs_n.png`, `endpoint_binding.png` and `epistemic_decomposition.png`. Each needs a title that states the takeaway, axes with units, and a one-sentence caption stored in `figures/captions.json` as `{filename: caption}`. Earlier figures that are still correct are kept.